Lane bookings at a community swimming pool live in a database that only the pool's own server can reach. The developer's scheduling agent asks to look up free lanes, the server runs the query, and the answer now has to get back to the agent.

In Claude Managed Agents (beta), this lookup is a custom tool: the agent calls it, and the client runs it. Once the agent calls the tool and the call is allowed, the client executes it and posts a `user.custom_tool_result` event to the session. `custom_tool_use_id` identifies the call with its `sevt_` event ID, and `content` holds the output as text blocks.

```bash
curl -X POST https://api.anthropic.com/v1/sessions/$SESSION_ID/events \
  -H "Content-Type: application/json" \
  -H "x-api-key: $ANTHROPIC_API_KEY" \
  -H "anthropic-version: 2026-10-21" \
  -H "anthropic-beta: managed-agents-2026-04-01" \
  -d '{
    "events": [
      {
        "type": "user.custom_tool_result",
        "custom_tool_use_id": "sevt_abc123",
        "content": [{ "type": "text", "text": "Lanes 2 and 5 are free at 18:00." }]
      }
    ]
  }'
```